**Testing enforcement with one of the model's own transcripts**

To learn whether a Claude model such as Claude Opus 5.5 rejects stale reasoning, take a conversation that this same model generated and change something ahead of a `thinking` block. Send it with the beta header `thinking-binding-controls-2026-08-01` and without the `prefix_mismatch_behavior` field, and send the untouched version for comparison. Entries of `thinking_mismatch_allowed` show that the request passed without the error, while a 400 on the edited version alone shows that it got the error. An empty array supports no conclusion. This procedure is the preserved-thinking enforcement probe.